# Forum thread: "No refresh token and no ID token from signing in with Claude"

**Original post.** I created a new app for signing in with Claude (the beta). It's a public client, so it sends no client assertion. My request has `scope` set to `offline_access`, and I haven't changed any settings. I want to know who signed in, and I want a refresh token. Are some scopes off limits to public clients?

**Accepted reply.** The client type isn't the obstacle. The discovery document's `scopes_supported` field lists `openid`, `email`, `profile`, and `offline_access`, and all four are available to both client types. You have two separate things to fix.

First, nothing in your request asks for an ID token, the token that identifies the person who signed in. You get one by including `openid` in `scope`. The parameter is required and accepts several sign-in scopes at once, for example `openid email`.

Second, check what your app has enabled. Creating an app for sign-in switches on three scopes: `openid`, `email`, and `profile`. The fourth needs a step from you. Open the app's **Permissions** tab, turn on **Offline access**, and only after that request `offline_access`.

With both fixes, your value becomes:

```text
openid offline_access
```

The refresh token you receive represents the other scopes that you requested, so list whatever else you need in the same value.

**Follow-up from the poster.** Later on I may add Linked billing. Do these four cover that?

**Reply.** No. These are the sign-in scopes. Linked billing is requested with its own billing scopes.